A museum audio-guide team has defined its agent with a plain model string. It now wants to tune how the model runs and is unsure where such settings belong or which fields are mandatory.

In Claude Managed Agents, an agent is a persisted, versioned configuration made with `agents.create()`. Only two fields are required. `name` is a human-readable label of 1-256 characters, and `model` selects the Claude model. The simple form is a bare model ID string, as in this TypeScript SDK call:

```ts
const agent = await client.beta.agents.create({
  name: "Gallery Guide",
  model: "claude-opus-5-6",
});
```

`model` can alternatively be an object taking `id`, `speed`, `effort` and `inference_geo`. The team's tuning goes there, with the model ID moving into `id`. All other agent fields, including `system`, `tools` and `skills`, are optional.